**After a crash during a long wait, my saved Claude conversation ended in a `wait` call with no answer. How do I avoid that?**

Store the assistant message later. With async tools on the Messages API, your application can hold Claude's `wait` call for minutes while background work runs. If the response is already in `messages` and an error hits during that hold, its calls are left unanswered. Anthropic's Python loop appends a response that has tool calls only when the hold is over and the results are built:

```python
late_results = take_finished(limit)   # the hold: wait for a running call
# ...build first_results: one tool_result per call in the response, wait included...
add_response(response.content)        # append the assistant message now
add_results([*first_results, *late_results])  # then the user message
```

Those helpers are the program's own functions. An error inside `take_finished` now leaves `messages` as it was before the response.